The production software at a textile mill is decades old, and a contractor wants an assistant that reads huge stretches of it at once to explain how orders flow. The contractor has two worries: finding the switch that unlocks a larger input size, and whether the model loses track of its instructions deep into the material.

Claude Opus 5 has a 1M token context window, the amount of text it can work with at once. That figure is both the default and the maximum, so there is no larger size to step up to.

On the second worry, Claude Opus 5's instruction following, tool calling and reasoning stay consistent throughout the window. The contractor can load the code that fits within 1M tokens alongside the instructions and tools, and expect consistent behavior across that span.